A podcast transcript editor reports broken tool arguments back to Claude by gluing a brace, a key and the raw text together by hand. Whenever the text contains quoted dialogue, the error report itself comes out malformed.

The report in question is the `INVALID_JSON` wrapper used with fine-grained tool streaming on the Claude API, a single-key object that holds tool input the client could not parse. It should be built with a JSON library, not by string concatenation, so that quotes and other special characters in the invalid input are escaped correctly. In Python, with `raw_input` holding the accumulated fragments:

```python
import json

content = json.dumps({"INVALID_JSON": raw_input})
```

The resulting string goes into the `content` field of a `tool_result` block that has `is_error` set to `true`. Since a partial JSON string is usually full of quotes, the library's escaping matters here.